Upgrading is the remedy when a self-hosted Claude Managed Agents server runs a release that lacks risk detection, which leaves the feature out of the console. When the release does include it, look at configuration next. On Docker Compose, open `.env`, remove any line that sets `CMA_RISK_DETECTION__SERVE`, and then carry out the Docker Compose restart step. In the settings file, the entry to find is `risk_detection.serve`: if its value is `false`, remove it and apply the change.